**All our CI runners are ephemeral. What's the supported way to kick off Claude Code cloud sessions, and is there a machine identity?**

Move the `claude -p` calls to a long-lived CI host. Ephemeral runners have no long-lived token for creating cloud sessions today, because the `user:sessions:claude_code` scope is capped at 30 days. On the persistent host, run `claude auth login` interactively with a dedicated automation user account, and repeat it before the 30-day refresh-token grant runs out.

That login is still bound to a user account. If your team needs a machine-identity path that isn't tied to a human account, contact your Anthropic account team. The same guidance covers testing self-hosted environments, which are in public beta on Team and Enterprise plans.